**Q: I keep my Claude Code configuration carefully tuned. My understanding is that adding a server with `claude mcp add --web` leaves that config untouched. Is that correct?**

A: Yes. When you add a remote MCP server with `claude mcp add --web`, it becomes a connector that lives on your claude.ai account, so your Claude Code configuration stays the same. The connector works in both claude.ai and Claude Code, which means that a server added this way from the terminal is also usable in claude.ai. You run the command with a name and the server's https:// address. The claude.com changelog announced this on Dec 3, 2026, for paid plans.